**Self-Test: Five Scenarios for Claude API Developers**

**1. A publisher wants a model that writes in its house style and asks where to upload training data on the Claude API. What is the reply?**
Fine-tuning is not currently offered on the Claude API. The publisher should raise its interest with its Anthropic contact. It should also know that Claude is no bare language model, having already been fine-tuned as a helpful assistant.

**2. What would fine-tuning do, and what caution comes with it?**
It trains a pretrained model further on additional data, after which the model reflects and mimics that dataset's patterns and characteristics. This can suit a model to a particular writing style, task or domain. The data needs careful thought, as does its possible effect on the model's performance and biases.

**3. A user pastes in a very long manuscript and discusses it for many turns. Which model property matters?**
The context window matters, meaning the text that a model can reference while generating. Larger windows accommodate longer and more complex prompts. With a smaller window, a model might be limited in handling long prompts or in staying coherent through an extended conversation.

**4. A live chat feature feels sluggish. Name the quantity and what influences it.**
The quantity is latency, the time between sending a prompt and getting the generated output. Real-time applications, chatbots and interactive experiences depend on keeping it low. Influences include network conditions, hardware capabilities, model size, and how complex the prompt and response are.

**5. Which protocol is likened to a USB-C port for AI applications, and why?**
Model Context Protocol (MCP) earns the comparison. This open protocol standardizes how applications supply context to large language models and unifies the connection to different tools and data sources. It lets AI systems hold consistent context across interactions and access external resources in a standard way.